**I thought the Viberate music data plugin for Claude contained nothing but data lookup tools. Is that so?**

No. Besides its search and music data tools, the Viberate music data plugin includes four subscription tools: `buy_subscription`, `cancel_subscription`, `get_subscription_status` and `manage_subscription`. They appear in the same tool list on the plugin's Claude marketplace page as the artist, track and festival tools, such as `get_artist_metrics`, `get_track_chart` and `get_festival_lineup`. Going by their names, the four correspond to buying a subscription, cancelling one, getting its status and managing it. Of the 23 tools listed for the plugin, these four are the ones with "subscription" in the name.